Claude in Amazon Bedrock and Claude Platform on AWS both bring Claude to AWS customers, but different parties run them.

| Offering | Run by | Billing |
| --- | --- | --- |
| Claude in Amazon Bedrock (`bedrock-mantle`) | AWS-managed infrastructure | AWS-native |
| Claude Platform on AWS | Anthropic | AWS Marketplace |

The Bedrock offering also has AWS-native authentication and security boundaries. For running agents on Amazon Bedrock, the product is Claude Managed Agents for Amazon Bedrock.